Beautiful.ai is a plugin listed in the Claude marketplace on claude.com that builds and edits presentations together with the user, inside the chat. Its listing describes the starting step simply: the user says what they need, and the plugin produces a designed deck. That deck appears in the user's workspace and is built on their Brand Kit.